**How Unblocked says context reaches a coding agent**

Unblocked, a plugin on the Claude marketplace, describes its product as a single MCP (Model Context Protocol) server and claims that "One MCP server replaces a dozen." The walkthrough below sets out the work that its listing attributes to that product.

1. **Connecting.** A team's context is scattered across code, messaging platforms, issue trackers, documentation, and product and production data. Unblocked says it connects these places to give agents organizational understanding, which is knowledge about the team's work that goes beyond the code.
2. **Reconciling.** Where sources conflict, Unblocked says it reconciles them.
3. **Enforcing permissions.** The permissions that apply are the ones the team has already set in each tool, and Unblocked says it enforces them.
4. **Preparing.** Context is ranked, compressed and assembled server-side, before it reaches the agent.
5. **Reasoning.** Because that preparation has already happened, Unblocked claims, the agent reasons over higher-quality input.

The outcome that Unblocked claims for this arrangement has three parts. The code is reliable and reflects how the team actually builds software, it is generated with fewer tokens, and it takes less back-and-forth.

On the Claude marketplace page, the plugin's tool list has two entries, `context_research` and `context_get_urls`.